Deleting the approval code looked like a fair cleanup at a camping-gear rental firm: its stock agent had just been switched from asking every time to deciding automatically. The next run stalled partway through.

The `auto` permission policy in Claude Managed Agents still lets calls pause. When `auto` reaches no determination on a tool call, the call is held with evaluated permission `ask`, exactly as under `always_ask`. An agent configured with `permissionPolicy: BetaManagedAgentsAutoPolicy::with()` therefore needs the same handler in its PHP stream loop (SDK 1.0.0+):

```php
use Anthropic\Beta\Sessions\Events\ManagedAgentsUserToolConfirmationEventParams;

if (in_array($event->type, ['agent.tool_use', 'agent.mcp_tool_use'], true) && $event->evaluatedPermission === 'ask') {
    $client->beta->sessions->events->send(
        $session->id,
        events: [
            ManagedAgentsUserToolConfirmationEventParams::with(
                result: approve($event) ? 'allow' : 'deny',
                toolUseID: $event->id,
            ),
        ],
    );
}
```

The developer writes `approve()`. It should answer `deny` when nobody is watching the run, and it should never answer `allow` to every paused call.